Mei is a frontend developer building a screen that displays the credentials of a Claude Tag Bundle. The backend is not ready, so she wants realistic mock values instead of strings like "foo".

The example response of the Claude API's beta List Bundle Credentials endpoint (`GET /v1/organizations/claude_tag/bundles/{bundle_id}/credentials`) gives her a model. Some of the fields of its credential look like this:

```json
{
  "id": "apc_01SvpyRQK3nN6eH9uhRA7n1q",
  "allowed_hosts": ["api.example.com"],
  "last_used_at": null,
  "path_prefixes": ["/api/v1/"],
  "read_only": false,
  "type": "bundle_credential"
}
```

In this example, `type` is `"bundle_credential"` and the `id` begins with `apc_`. Hosts and path prefixes are arrays of strings, `read_only` is false, and `last_used_at` is null. Mei's screen should render those arrays as lists and handle a null where a date column might expect a value.